**Must I remind everyone to pick the EFS options each time they create a workspace?** *It keeps slipping people's minds.*

An organization-wide setting handles this. **Policy for new workspaces** lets you select the settings for newly created workspaces so that they use Enterprise Frontier Safeguards (EFS) controls. EFS is in beta on Claude Platform, and the policy is an optional part of its setup. To set it, or to change it later, open the Data retention page in the Claude Console, select **Organization** at the top, and find **Policy for new workspaces**. It doesn't change workspaces that already exist. Add your bucket or register your key before the policy requires one, or nobody can create a workspace that keeps Sealed Safety Data.